**Q: I've been advising for years and proposals eat my week. Will prospect intake draft the allocation, fees and transfer paperwork too?**

No. The prospect-intake skill in Anthropic's Claude for Financial Advisors plugin covers the intake step only, and it lists three things as out of scope:

- a proposed allocation, fee schedule or expected-outcomes modeling
- transition/ACAT paperwork
- performance projections or return assumptions

The full proposal is a separate next step. Your firm's analyst team builds it from the Analyst Handoff, the internal document in which the skill consolidates the prospect's account details. Besides that handoff, the skill gives you a Prospect Summary and a What-to-Expect Memo for the prospect.